**Errata for an internal wiki page on Claude batch costs**

Four statements on our wiki page about the Message Batches API, the asynchronous way to process Messages requests in bulk, dropped important conditions. Prices below are batch rates per MTok (million tokens).

1. *Printed:* "Claude Haiku 5.5 always costs $0.05 in and $0.25 out." *Corrected:* That rate, the lowest of all batch prices, covers prompts up to 100,000 tokens. Beyond that length, Haiku 5.5 bills $0.25 for input and $1.25 for output, which is half of Claude Haiku 4.5's $0.50 and $2.50.

2. *Printed:* "The priciest batch models are the Mythos ones." *Corrected:* The top rate is $7.50 input and $37.50 output, and it belongs to Claude Opus 4.1 and Claude Opus 4. Both are retired. Opus 4.1 is excepted on Claude Models on Google Cloud (Google managed) and Bedrock, while Opus 4 is excepted only on Claude Models on Google Cloud (Google managed). A retired model may remain available on other cloud platforms.

3. *Printed:* "Any team can select a Mythos model." *Corrected:* Claude Mythos 5.2 ($4 / $20), Mythos 5.1 and Mythos 5 (both $5 / $25) have limited availability. The organization must be verified through an Anthropic verification program, for instance the Cyber Verification Program, by applying to the one that fits its use case.

4. *Printed:* "Sonnet 4 and 4.5 are priced, so they are current." *Corrected:* Each is priced at $1.50 input and $7.50 output, yet each is retired. The exception for Claude Sonnet 4.5 is Amazon Bedrock (bedrock-runtime). For Claude Sonnet 4 it is Claude Models on Google Cloud (Google managed).